# Retrospective: launch day for a first EFS customer

A platform brought its first customer onto Enterprise Frontier Safeguards (EFS). The platform held the customer's bucket in Amazon S3, and Anthropic had already approved the customer's user profile. This write-up records the day's decisions.

**Testing came first.** A platform verifies the setup before sending real requests for its first EFS customer. Because the team held the bucket, it sent test requests through the workspace with EFS on, each with the customer's user profile ID in the `anthropic-user-profile-id` header, which belongs on every request made for that customer.

**The test prompts were harmless on purpose.** Anthropic attributes these requests to the customer whose ID they carry, so the team asked for short summaries of a bread recipe. The standing rule also applied: protected health information never goes to a workspace with EFS on.

**Success was read from the bucket.** The team watched for new objects under `slab/` or `safeguards-data/slab/`, since new objects under either prefix show a working setup. Had nothing arrived, the next move was the set of checks for an Amazon S3 bucket. Cloud Storage buckets have their own checks.

**The launch was held back briefly.** The first new object appeared at 14:05, and an engineer proposed opening real traffic immediately. The required wait is 10 minutes from that first object, so real traffic started at 14:15.

**One gap was fixed afterward.** The gateway logged `msg_...` message IDs without the customer. It now stores the user profile ID beside each such message ID, which can help trace Safety Cases and Access Transparency records to a customer.